**Scoping an Okta SSO/SCIM email mismatch**

An Okta SSO/SCIM email mismatch, where SCIM provisioning and single sign-on send Claude different emails, can be systemic or limited to individual accounts in an Enterprise plan or Console organization. When most or all provisioned people are affected, the cause is systemic and the fix belongs in the identity provider's SCIM attribute mapping. When only one or two people are affected, the issue lies with those accounts: open Directory → People → [User] → Profile in Okta and compare the Login and Email values, since differences between them produce mapping mismatches.